**Q: Events in my React Native Zoom Meeting SDK integration seem totally unpredictable, and I can't find a pattern. What usually causes that?**

Look at how your listeners are attached and removed. In the fast decision tree of the Meeting SDK React Native preflight runbook, from Claude's partner-built Zoom plugin, random event behavior is traced to two possible causes: listeners that were attached multiple times, or listeners that were detached too early. Elsewhere the same runbook places handler registration at SDK initialization and listener removal at component or app teardown, which gives you two points in the code to compare against what your app actually does.